The iOS Simulator pane in Claude Code Desktop shows your app running in Apple's iOS Simulator, and it depends on where the session runs. For Claude to use the pane, it needs a Claude Desktop session that runs on your Mac. A local session is one example of a session that qualifies. The pane is in public beta and is offered in Claude Code Desktop on macOS.